**The Safety Assessment Committee in IND Safety Reporting**

Anthropic's anthropics/healthcare GitHub repository contains a Claude Code skill called clinical-trial-protocol, which generates preliminary protocols for drug and device trials. It bundles an NIH/FDA protocol template for Phase 2 and 3 trials. One footnote in that template describes the safety assessment committee by quoting page 4 of the FDA Draft Guidance for Industry "Safety Assessment for IND Safety Reporting." IND stands for Investigational New Drug Application.

The draft guidance defines the committee as "A group of individuals chosen by the sponsor to review safety information in a development program (i.e., across trials, INDs, and other sources) for IND safety reporting purposes." Two points follow from this wording: the sponsor selects the members, and the scope of review is the development program as a whole.

Within that scope, the committee should oversee the investigational drug's safety profile as it evolves. At appropriate intervals it should evaluate the cumulative serious adverse events from every trial in the program, along with other important safety information that is available. The guidance's examples of such information are findings from epidemiological studies and results of animal or in vitro testing. When needed, the committee should also compare event rates between investigational and control groups on an unblinded basis. The stated purpose of this work is to let the sponsor meet its obligations under § 312.32(b) and (c).

The guidance frames the committee's primary role as advisory. It should review important safety information on a regular basis, add reviews as needed, and give the sponsor a recommendation. That recommendation helps the sponsor determine whether a single event, or a group of events, meets the criteria for IND safety reporting.